**Self-check quiz: memory calls in the Python SDK**

Topic: host-side access to Claude Managed Agents memory stores, which are workspace-scoped sets of text documents that outlast a session. The feature is in public beta under `agent-memory-2026-07-22`. In the code, `client` is the SDK client and `store` is a store object.

**1. What does this call return, and when does it fail?**

```python
mem = client.beta.memory_stores.memories.create(
    store.id,
    path="/preferences/formatting.md",
    content="Always use tabs, not spaces.",
)
```

*Answer:* It returns the new memory object. It fails with `409` when a memory already exists at `/preferences/formatting.md`.

**2. Which value goes first in a later `memories.update` of that memory: the path or `mem.id`?**

*Answer:* `mem.id`. Creation is addressed by path, while updating is addressed by the `mem_...` ID, with the store passed as `memory_store_id=`.

**3. True or false: changing both the text and the location of a memory takes two updates.**

*Answer:* False. A single `memories.update` can set `content`, `path`, or the two at once.

**4. A script calls `memories.list(store.id)` and needs the text of each memory. What is missing?**

*Answer:* `view="full"`. The default `"basic"` view returns metadata without `content`.

**5. Name every `precondition` type that `memories.update` supports, and give its shape.**

*Answer:* There is one, `content_sha256`. It is an object with two keys, `{"type": "content_sha256", "content_sha256": mem.content_sha256}`. It gives optimistic concurrency to code that reads a memory, modifies it and writes it back.